Every few quarters the filenames of NCCI, PFS and add-on code (AOC) files change pattern, and a federal download in the anthropics/healthcare fraud-detection skill then returns a 404. The current name can be found on `data.cms.gov` or on a landing page such as `cms.gov/medicare/payment/fee-schedules/physician`. Only the URL template in the `SOURCES` definition of `scripts/fetch-reference.js` needs updating; editing the `ingest` spec is warranted only when the shape of the file has also changed. This procedure is set out in the skill's REFERENCE-DATA.md.